# Runbook: switching off a slow custom tool

**Applies to:** agents on the Claude Messages API that answer a custom tool with async tools, meaning a first `tool_result` with `status: "running"` and the outcome in a late result. The example tool is `export_report`.

**Goal:** stop Claude from starting exports in conversations that have already used the tool.

1. **Leave the definition in `tools`.** Every later request of such a conversation needs it. That holds when exports are running and also when all of them ended long ago. A request without it returns a 400 error.

2. **Pick the retirement method by model.** If the model supports mid-conversation tool changes, which are in beta, withdraw `export_report` with a `tool_removal` block. If it doesn't, Claude can still call the tool, so refuse each new call with a `failed` result:

```json
{
  "type": "tool_result",
  "tool_use_id": "toolu_40",
  "content": "export_report is no longer available.",
  "status": "failed"
}
```

   The `content` of a `failed` result must be text and can't be empty. Don't add `is_error` to the block, because it can't appear together with `status`.

3. **Stop sending once an export has ended.** When the final result for an export call has gone out, that call takes nothing more. Drop trailing output from the export worker, such as shutdown messages.

4. **Check history cleanup.** If the shutdown includes pruning old turns, an ended export call and its first result must stay for as long as `messages` still include a later result of that call.

**If 400 errors appear after the rollout:** compare the `tools` array against the async calls in the failing conversation and restore any missing definition.